**Do I have to set something for Claude Code to pick up the skills I enabled on claude.ai?**

Often you don't. A terminal session where you sign in with your claude.ai account syncs those skills without any variable.

When you want to request the download explicitly, set `CLAUDE_CODE_SYNC_SKILLS` to `1`, which makes Claude Code download the skills enabled for your claude.ai account:

```bash
export CLAUDE_CODE_SYNC_SKILLS=1
```

Two requirements come with it. You must be using claude.ai authentication, and in an interactive session the variable needs Claude Code v2.1.323 or later.